**Does the ZDR mark step have to be repeated on a replacement user profile?**

*We need to move one end customer onto a fresh Claude API user profile. The old one is already marked eligible for zero data retention, so I figured we'd just start sending the new ID.*

Mark the new profile first, and only then send its ID on requests. Marking means updating the profile's `policy_attestations` with the `efs_edc_20261119` key, using the `platform-efs-attestation-2026-11-05` beta.

Treat the swap as an exception, too. An end customer's user profile shouldn't change, and when a change is needed, it shouldn't happen more than once in any 30-day period. A mark covers only the end customer you checked, so don't reuse their profile for anyone else.